A game developer has the habit of tapping J twice to leave typing mode in her editor, so her hand never reaches for Escape. After turning on vim mode in Claude Code with the Editor mode setting in `/config`, she opens `~/.claude/keybindings.json` and tries to recreate the trick there.

The keybindings file is the wrong tool for this. Vim keys in Claude Code are not remappable through it. Keybindings handle component-level actions such as toggling todos or submitting a message, while vim mode separately handles cursor movement, modes and motions at the text input level.

The right tool is the `vimInsertModeRemaps` setting. It maps a two-key sequence typed in INSERT mode, such as `jj`, to Escape. In vim mode, Escape switches from INSERT mode, where text is typed, to NORMAL mode, which is the result she wants from the double J.